An `ERROR` status in the trace of a batched Claude API request doesn't establish that the request failed, so check the Message Batch's results for the outcome. The failed span may belong to an attempt that the API retried successfully. Repeated processing gives one request several `anthropic.messages.create` OpenTelemetry spans, in separate traces. When spans have Full content, look for the reply, and for content on tool spans, in the trace of the attempt that produced the result, as the other attempts' traces don't have them.